**Will `terraform plan` in CI always catch an attempt to replace a deletion-protected Anthropic resource? We use `replace_triggered_by` in a few places.**

Not always. With `deletion_protection` on, the Anthropic Terraform provider refuses to replace a resource, but the stage of the failure depends on the cause:

* A configuration change that replaces the resource fails at plan time.
* A replacement forced by `replace_triggered_by`, `-replace`, or a tainted resource can get through the plan without errors and then fail at apply. Terraform doesn't tell the provider about these forced replacements.

The second case is the dangerous one. Before it stops, the apply can destroy resources that depend on the protected resource. When you intend such a replacement, turn protection off first, in an earlier apply.